A contractor writing a small C++ tool joins a Zoom Video SDK session on Windows, and then nothing happens. His event handlers compile, the program runs, and none of them is ever called. He starts doubting his own logic.

The Zoom plugin's `video-sdk/windows` skill names a different suspect. It states that 99% of "callbacks not firing" issues in the Zoom Video SDK for Windows are caused by a missing Windows message loop, and it marks this as the "MOST COMMON ISSUE". The reason, per the skill, is that the SDK uses the Windows message pump to deliver callbacks. Without that loop, callbacks are queued but never fire.

So the first thing to check is whether his application runs a Windows message loop at all. The skill's guide is `troubleshooting/windows-message-loop.md`, listed first for runtime errors, followed by `troubleshooting/common-issues.md` for error code tables.